**Q: I assumed each featured skill in Claude Science would get a boolean in the audit log, but I'm seeing arrays, and sometimes null. How do I read them?**

Individual choices are logged as lists of ids. In a `ClaudeOrganizationSettingsUpdated` activity from the Claude API's `GET /v1/compliance/activities`, the `updates` entry `claude_science_featured_skills_enabled_list_changed` tracks the featured skills individually turned on for members in the standalone Claude Science desktop app. Its counterpart, `claude_science_featured_skills_disabled_list_changed`, tracks the ones individually turned off.

For both types, `previous_value` is the array of skill id strings immediately before the change and `current_value` is the array immediately after. A null carries the same meaning as an empty list: no skills are on that list.